**Can I paste the refused `content` into the retry as it is? Doesn't it contain the refusal message?**

It doesn't contain it, but it needs cleanup. In Claude's fallback credit beta, when the token can continue the response, `content` holds nothing but the model's output, and the explanation sits in `stop_details.explanation`. Edit the blocks in this order before sending them back:

1. Drop every client `tool_use` block that lacks a `tool_result`.
2. Drop a `fallback` block left by an earlier server-side fallback. To keep it in place, send a `server-side-fallback` beta, because the block requires one.
3. Look at the last remaining block. If it is `text`, remove its trailing whitespace.

For example, when output ends with text followed by an unanswered client tool call, step 1 makes the text last and step 3 trims it.